A fashion lookbook captioning tool should charge each boutique's Claude usage to that boutique, and the developer wants to renew access later without another approval. She is assembling the first server call.

That call is the pushed authorization request (PAR) of Claude Platform OAuth, a beta whose parameters can change. Alongside the client authentication, `state`, code challenge and connection parameters, it sets these three:

```text
response_type=code
redirect_uri=https://lookbook.example.com/callback
scope=billing:attribution offline_access
```

`response_type` is always `code`. The `redirect_uri` can be up to 2,048 characters and must exactly match a URI registered on the app. The one exception is a local-development URI registered with an asterisk port, such as `http://localhost:*/callback`. The `scope` is either `billing:attribution` or `billing:attribution offline_access`, and she picks the second because `offline_access` adds a refresh token.